**Q: I maintain a GitHub project, and an outside contributor sent a pull request from their fork. I thought PR Steward covered every pull request in a repository where it's turned on. Why not this one?**

It doesn't cover all of them. Claude Code's PR Steward skips a pull request in either of these cases:

- The pull request comes from a fork.
- The pull request's author lacks write access to the repository.

Either condition is enough alone, so a pull request from a fork is skipped even when its author has write access. Your contributor's pull request meets at least the first one. On pull requests like this, you fix the failing checks and answer the review comments yourself.